**Pre-launch checklist: a TypeScript service built on the tool runner**

Work through these items before releasing a service that uses the tool runner from Anthropic's TypeScript SDK.

1. **Confirm the platform.** The feature is in beta on each supported platform: Amazon Bedrock, Amazon Bedrock (bedrock-runtime), Claude Platform on AWS, Claude Models on Google Cloud (Anthropic managed or Google managed), Microsoft Foundry and the Claude API.

2. **Confirm the model ID.** It should be one of `claude-fable-5-2`, `claude-mythos-5-2`, `claude-fable-5-1`, `claude-mythos-5-1`, `claude-fable-5`, `claude-mythos-5`, `claude-mythos-preview`, `claude-opus-5-6`, `claude-opus-5-5`, `claude-opus-5`, `claude-sonnet-5-6`, `claude-sonnet-5-5`, `claude-sonnet-5`, `claude-haiku-5-5`, `claude-haiku-4-5-20251001`, `claude-opus-4-8`, `claude-opus-4-7`, `claude-opus-4-6`, `claude-sonnet-4-6` or `claude-opus-4-5-20251101`.

3. **Look for leftover hand-written loop code.** The runner already executes tools when Claude calls them, drives the request/response cycle, tracks conversation state, and supplies type safety and validation.

4. **Audit every `betaTool()` definition.** This helper comes from `@anthropic-ai/sdk/helpers/beta/json-schema` and takes `name`, `description`, `run` and a JSON Schema `inputSchema` with `type: "object"`, `properties` and `required`. It is an exception to the validation in item 3: Claude's input is not checked at runtime. Any check that the tool depends on belongs inside `run`.

5. **Verify how the answer is read.** Awaiting the runner yields the final message, and the text sits in its content blocks. In this snippet, `client` is a `new Anthropic()` instance and `lookupTool` is one of the service's tools:

```typescript
const finalMessage = await client.beta.messages.toolRunner({
  model: "claude-opus-5-6",
  max_tokens: 1024,
  tools: [lookupTool],
  messages: [{ role: "user", content: "Where is order 118?" }]
});

for (const block of finalMessage.content) {
  if (block.type === "text") {
    console.log(block.text);
  }
}
```

The `type` test limits the output to text blocks before `block.text` is read.